A podcast research assistant does its heavy analysis on Claude Opus 5.6, sends quick follow-ups to another model, and picks an API key at random from several organizations. Nothing errors, yet the analysis sometimes seems to lose its earlier reasoning.

That reasoning lives in thinking blocks, and the API drops Claude Opus 5.6's blocks in two situations. One is a request sent to another model. The other is a request from an account that neither produced the blocks nor is linked to the one that did; on the Claude API, accounts are organizations. The assistant should continue each conversation in the account where it started instead of choosing keys at random. It should also keep sending the full history on every turn, so that Claude Opus 5.6 can read its blocks when the conversation switches back from the other model.